The security disclosure process of the Model Context Protocol (MCP) governs the security-sensitive details of a critical fix, the kind of specification change allowed after hard freeze, 1 month before release. During an embargo, the record of the decision and the validation stays in a restricted channel. It is published when disclosure permits.